Staring at a blank page, a second-year student has two things due: an answer for a tenant in an eviction case and a written analysis for his professor.

Claude for Law School Clinics, a plugin from Anthropic's anthropics/claude-for-legal repository, treats these differently. `/draft [doc]` produces a jurisdiction-aware first draft of documents such as asylum applications, eviction answers, protective orders and demand letters. It doesn't produce final work product.

`/memo` gives an IRAC-scaffolded case analysis with research gaps flagged. It builds the frame and does not write the analysis. He will find markers such as these, where the application and the conclusion are blank by design and his own reasoning fills them:

`[STUDENT ANALYSIS: ...]`
`[STUDENT CONCLUSION: ...]`